The Claude Console is Anthropic's web tool for crafting and testing prompts, available at https://platform.claude.com/. Developers work with it directly in the browser, where they can write a prompt for Claude and try it out. It is one of the resources Anthropic offers for getting started with Claude, alongside the Quickstart, which shows how to make a first API call in minutes.